"Where do I upload my server code?" asks a developer building a recipe-costing assistant for a restaurant chain. She has written an MCP server that looks up ingredient prices, and she assumes the route that connects Claude agents to private tools will also run that server for her.

It won't. MCP tunnels on Claude Platform, in research preview with access by request, route traffic to MCP servers in your private network. A tunnel does not host those servers. Having one or more MCP servers running in your private network is a prerequisite for using a tunnel.

Her order of work follows from that. She first deploys the pricing server on the chain's own network and keeps it running herself. Then she creates a tunnel in the Claude Console and runs the tunnel stack inside the same network, so that traffic has a server to reach.